The technology director of a community bank that is an FIS client is weighing whether to hire a team to build AI agents from scratch. FIS has said its clients won't need to build this infrastructure themselves.

FIS, which describes itself as sitting "at the center of how money moves for thousands of financial institutions worldwide," said that when it began building AI agents it needed a provider it could trust and that "Anthropic was the clear choice." According to FIS, the two companies are building an agent that compresses AML (anti-money-laundering) investigations from days to minutes. FIS said agents for credit decisioning, fraud prevention and deposit retention are to follow. The statement appears on Anthropic's Claude for financial services page, and the director should read the later agents as planned.